An agent that reads nothing but the account record for A-2201 (Pelledryn Data Sciences) misses the most important fact about the customer in the Agent SDK workshop's account-intelligence breakout from Anthropic. Executive sponsor David Oyelaran is leaving at the end of the month, news that day-to-day owner Sarah Vance passed along by email on February 4. The message is buried in the interaction history, stored in `tickets.json` under the ID INT-0917.